**Telling pattern from noise in feedback**

User feedback contains both meaningful patterns and noise, and someone reviewing it needs to tell the two apart. Claude can help by surfacing the themes and pain points that recur across the feedback. A person looking for this example on Claude Academy's Claude product page will find it titled "Analyze patterns in user feedback."